**Three recommended strings for answering `wait`**

The answer to a `wait` call in Claude API async tools (on models that support them) has wording that Anthropic recommends and the API doesn't check. A late result is a result sent afterward for an earlier call.

| The message with the answer | `content` |
| --- | --- |
| Has a late result, running or final | `A result arrived.` |
| Has none, and leaves a call running | `No news. The wait ended after {seconds} seconds.` |
| Has none, and leaves no call running | `No call is running.` |

Replace `{seconds}` with the whole seconds you held the call unanswered, or `0` if you didn't hold it.